An engineering manager holds one API key that opens a whole vendor platform, but she wants Claude to reach only the reporting URLs on that host.

In Claude Tag's custom connector form, which connects services missing from the **Add a connector** list, the **Path prefixes** field does this. It restricts the credential to specific URL paths under the host entered in **Allowed websites**. She enters the paths of the reporting endpoints.

The field is optional, with one exception: it is required when the host is `api.atlassian.com`.

It isn't always visible. For the **MCP Connector** credential type, an OAuth sign-in to a listed provider or a remote MCP connector, **Path prefixes** is shown only when the chosen provider doesn't fix its own hosts and paths.